To check whether a second turn still matches the cached beginning of the first, send two linked Claude API requests from the Python SDK. The opening call has no predecessor and passes `None`; the follow-up reuses the same system prompt, appends Claude's reply and the next question, and names the first response's `id`.

```python
client = anthropic.Anthropic()
SYSTEM = "You analyze a long report. <document>...</document>"

r1 = client.beta.messages.create(
    model="claude-opus-5-6",
    max_tokens=1024,
    cache_control={"type": "ephemeral"},
    system=SYSTEM,
    messages=[{"role": "user", "content": "List the findings."}],
    diagnostics={"previous_message_id": None},
)

r2 = client.beta.messages.create(
    model="claude-opus-5-6",
    max_tokens=1024,
    cache_control={"type": "ephemeral"},
    system=SYSTEM,
    messages=[
        {"role": "user", "content": "List the findings."},
        {"role": "assistant", "content": r1.content},
        {"role": "user", "content": "Rank them."},
    ],
    diagnostics={"previous_message_id": r1.id},
)
```

The `diagnostics` argument in both calls turns on cache diagnostics.